Customer satisfaction of 98% alongside 80-90% resolution rates in complex financial support was one of the results Anthropic cited in November 2025 to show AI agents delivering expert-level work. The article "Building AI agents for startups" attributes both figures to a platform that provides AI-powered customer support for financial institutions. That platform is Gradient Labs.